**Briefing: Shopify's use of Claude**

*As described in Anthropic's "The Enterprise AI Transformation Guide for Retail"*

**Company.** Shopify is the global e-commerce platform powering millions of merchants.

**Problems.** The guide identifies one external and one internal problem. Running an online business calls for expertise in marketing, analytics, inventory management and customer engagement, and small merchants and first-time entrepreneurs often lack the resources for dedicated specialists. Inside the company, teams needed faster ways to build tools without bottlenecking on engineering resources.

**Vendor choice.** Shopify evaluated multiple AI providers before selecting Claude. The stated reasons were Claude's reasoning capabilities and its balance between latency and quality, which the guide calls critical for real-time merchant interactions.

**Merchant product.** Sidekick is Shopify's AI assistant for conversational commerce guidance, and it runs on Claude. It has three jobs named in the guide: guiding new merchants through setup, helping optimize listings, and surfacing growth opportunities from business data. When a merchant asks something in natural language, Claude translates the request into actionable insights. Part of that work is converting questions into ShopifyQL queries, which previously required technical expertise.

**Internal use.** Claude lets teams across Shopify build their own tools without waiting for engineering support.

**Reported results.**
- Merchants reach their first sales in days rather than weeks.
- Analytics insights are accessible without technical expertise.
- Employees across departments build sophisticated internal applications in minutes.